**Q: I set `allow` for a plugin server's tools in my normal managed MCP entry, but it has no effect. Why?**

The server may be one that Claude Code runs. In Claude Desktop on 3P (third-party), Claude Code runs some plugin MCP servers, and different rules apply to them. For those servers, `allow` counts only when it is set in a `managedMcpServers` entry with `transport: "policy-only"` or in `orgPluginSettings`. Claude Code managed settings also usually win unless `parentSettingsBehavior: merge` is set, so check those if moving the rule doesn't help. Keep one limit in mind as well: no `toolPolicy` value stops hooks on these Claude Code-run servers, and none stops hooks to SSH hosts.